Hannah, a QA engineer, wants the record for one specific release of her team's add-on. She copied the Go line that lists all releases, changed the method name and left the add-on's ID in the second position. The code compiles, because the argument is a plain string, but it asks for the wrong thing.

The method is `client.Beta.Organization.Plugins.Versions.Get`, a beta call in the Anthropic Go SDK (anthropic-sdk-go) that fetches a single version of an organization plugin. Its positional string argument is the version, not the plugin ID. `Versions.List` differs here, since it takes the plugin ID in that position.

```go
// params is an anthropic.BetaOrganizationPluginVersionGetParams
v, err := client.Beta.Organization.Plugins.Versions.Get(ctx, version, params)
```

The request goes to GET /v1/organizations/plugins/{plugin_id}/versions/{version}, and the result is `*anthropic.BetaPluginVersion`. Hannah fixes her bug by passing the version string after the context.